The MongoDB Atlas plugin for Claude can search MongoDB knowledge in addition to working with clusters and data. Its listing in the Claude marketplace describes the feature this way: "Query official MongoDB documentation and expert guidance directly from the assistant knowledge base." Two kinds of material are therefore searchable, the official documentation and expert guidance, and both are reached through the assistant knowledge base.